**Administrator briefing: Claude Code 2.1.275**

Four items in the Claude Code 2.1.275 changelog affect people who administer Claude Tag, run a Claude apps gateway or collect telemetry.

*Claude Tag channel scope.* Access bundles in Claude Tag settings gained attach conditions, which determine the kinds of channel where a bundle applies. An Owner can now let a bundle apply in channels with guests or in Slack Connect channels as well, and not just in member-only channels.

*Claude Tag credentials.* The Credentials tab of an access bundle, found in Claude Tag admin settings, has new presets for Amazon CloudWatch, CloudWatch Logs, Amazon SNS, Google Cloud Monitoring and Cloud Logging. Datadog presets were added for four sites: US3, AP1, AP2 and US1-FED. A restriction came with them: new Datadog connections are now limited to Datadog's read and query API routes.

*Gateway identity.* Sign-in through a Claude apps gateway now includes the signed-in account. If the gateway names the account, the user has to confirm it before Claude Code saves the credential, and the account appears in `/status`. Signing out changed as well. For gateway sign-ins, `/logout` also ends the session on the gateway, provided that the gateway advertises token revocation.

*Telemetry.* A session whose configured `otelHeadersHelper` failed could export no telemetry without anyone noticing. Version 2.1.275 shows a warning at startup when that helper fails, so such sessions come to light.